A freelance developer has agreed to connect a client's invoicing tool to the client's accounting software, QuickBooks. She works with Claude and wants help that reaches from the first setup steps to the API calls themselves.

The Claude marketplace lists a plugin for this job, called Intuit Developer. Its stated purpose is building QuickBooks integrations with the Intuit Developer Platform. According to its listing, the plugin covers four areas: workspace and app setup, sandbox management, browser OAuth (authorization carried out in the browser), and generating verified QuickBooks API calls through the Intuit Developer Platform. Those areas match her project, since she needs an app, a sandbox to work in, authorization and working calls. To get the plugin, she opens the Intuit Developer page in the Claude marketplace and selects "Add to Claude", which opens in a new tab.